**Which setting links our current Anthropic org to a Google Cloud project? I'd like to flip it over in place.**

An in-place switch isn't possible. An existing Anthropic organization can't be converted into an organization for Claude Models on Google Cloud (Anthropic managed), and that holds for an organization you use with the Claude API directly.

Plan the move as a cutover to a new organization, and create that organization first. The account setup steps do this: you subscribe in Google Cloud Marketplace, enable the required services on the project, and set up the Anthropic organization. The result is a new Anthropic organization for your Google Cloud project, separate from any your company already has.